**Smallest agent definition with web fetch and search switched off?**

*My summarizer only works on text that I give it. I'd like something to copy for `ant apply`, on Claude Sonnet.*

Save this as `agents/summarizer.md`. It defines a Managed Agents agent on `claude-sonnet-5-6` for the Anthropic CLI's `ant apply` (2.18.0 or later):

```markdown
---
name: Summarizer
model: claude-sonnet-5-6
tools:
  - type: agent_toolset_20260401
    default_config: {permission_policy: {type: auto}}
    configs:
      - {name: web_fetch, enabled: false}
      - {name: web_search, enabled: false}
---

You are a helpful assistant that writes concise summaries.
```

The YAML between the `---` lines is the agent config. Both web tools are disabled by name under `configs` of the `agent_toolset_20260401` toolset. The Markdown after the closing `---` becomes the system prompt.